**Our clients say the Claude artifact links we sent them suddenly stopped opening. We're on Team. What could cause that?**

Check whether an owner turned off External sharing. A Claude artifact set to "Anyone with the link" can normally be opened by anybody who has the link, including people outside your organization and, for most artifacts, people who aren't signed in to Claude.

On Team and Enterprise plans, though, those links depend on the External sharing setting. If an owner turns it off, they stop working until it's turned back on. The exception is an artifact that an owner has allowed individually, whose link keeps working while External sharing is off.